Recording, phone and captions are the three examples given of Zoom Video SDK UI Toolkit features that need paid add-ons. If such a feature fails on an account, asking whether the developer depends on one of these add-on features is part of the diagnosis. The claim comes from "Video SDK Licensing and Account Prereqs", a reference file in the Zoom Plugin, a partner-built Claude plugin in the anthropics/knowledge-work-plugins repository, and the examples end in "etc." rather than forming a full list.